The machine rows of a floor layout in Anthropic's claude-for-manufacturing plugin form one pipe table, with one row per labelled shape on the drawing and eight required columns:

```
| Label | Asset | Asset name | Box | Zone | Read | Status | Confirmed at |
|---|---|---|---|---|---|---|---|
| Puma 3 | DOOSAN-PUMA-03 | Doosan Puma 3 | 0.07,0.64,0.16,0.22 | Cell C | clear | confirmed | 2026-11-10 |
```

Positions, including `Box` as `x,y,w,h`, are normalized 0 to 1 on the drawing, with the origin at top left. Unlabeled shapes that the person said are not machines get no row.